Fine-grained tool streaming on `/v1/messages` passes tool input to the client as Claude produces it, without validating the JSON first. Its eligibility for zero data retention (ZDR) comes with a condition. Although Claude Platform marks the feature Eligible for ZDR, restrictions apply to Covered Models, so the status should not be read as unconditional for every model that offers the feature.